`ANTHROPIC_API_KEY` beats `ANTHROPIC_AUTH_TOKEN` when both variables are set and the code passes no credential. The Anthropic C# v13, Go v2 and Java v3 SDKs then authenticate to the Claude API with the API key and issue a warning once. The C# SDK writes that warning to stderr, the Go SDK logs it, and the Java SDK, which reads the variables through `fromEnv()`, writes it to `System.err`.